Before launch, the makers of a museum audio guide list their failure cases. Visitors will ask about wars, weapons and plagues, and the team wants a second model to try whenever the first declines. The guide reaches Claude through Microsoft Foundry.

On that platform the retry has to happen on the application's side. Server-side fallback, the beta feature where a `fallbacks` parameter makes the API retry a refused request on another model, isn't available on Microsoft Foundry. A Foundry request that carries `fallbacks` gets a 400 `invalid_request_error` and no answer.

Two options remain: client-side fallback, or a retry that the team writes itself. Either way, the Foundry requests go out with no `fallbacks` parameter. If the guide also calls the Claude API directly, those requests can use server-side fallback on a supported model, such as `claude-opus-5-5`, with the `server-side-fallback-2026-07-01` beta.